The founder of a furniture brand is deciding whether to put more effort into wholesale or into the online shop. He wants to see how much each sales channel earned after product costs across the past year, and none of the ready-made reports cuts the numbers that way.

The Fulfil connector for Claude has a route for this. Fulfil is the ERP his company uses, and the connector lets Claude run read-only SQL, the query language for databases, against the Fulfil data warehouse. This is meant for questions the standard reports don't answer, and the listing's own example is gross margin by channel over the last four quarters. Because the SQL is read-only, the queries retrieve data without altering it. The connector's tools include `query_data_warehouse`, `discover_tables` and `get_table_schema`. The founder asks Claude for gross margin by channel over the last four quarters.